A freelancer maintaining a florist's ordering site hesitates over a review prompt. It promises the model that a later check will weed out weak findings, and his setup has no later check, only one call to Claude Sonnet 5.

The prompt is the recommended coverage language for Claude Sonnet 5 code review:

```text
Report every issue you find, including ones you are uncertain about or consider low-severity. Do not filter for importance or confidence at this stage - a separate verification step will do that. Your goal here is coverage: it is better to surface a finding that later gets filtered out than to silently drop a real bug. For each finding, include your confidence level and an estimated severity so a downstream filter can rank them.
```

He can use it today. Although it mentions a separate verification step, the prompt can be used without an actual second step. Moving confidence filtering out of the finding step often helps, though, so a real follow-up stage is worth considering later. Until then, he can sort the findings himself by the confidence and severity that the prompt requests.